# Decision guide: one cache breakpoint or several in a Claude request

Prompt caching in the Claude Messages API stores prompt prefixes at breakpoints, the blocks marked with `cache_control`. A request can define up to 4 of them. Whatever the count, the layout comes first: tool definitions, system instructions, context and examples go at the beginning of the prompt, and `cache_control` marks where reusable content ends.

**All the static content changes together.** One breakpoint at the end of that content covers it.

**Sections change on different schedules.** Give each section its own breakpoint. Suppose the tools rarely change while the context updates daily. Prefixes form a hierarchy in the order `tools`, `system`, `messages`, with each level built on the previous ones. A breakpoint at the end of `tools` hashes a prefix that a daily edit in `system` doesn't touch. A breakpoint at the end of `system` covers both levels, so its hash changes with the daily edit.

**The cached content needs exact control.** Additional breakpoints determine precisely which prefixes get entries.

**A conversation grows in large steps.** The system searches backward from a breakpoint for an earlier write across only 20 positions. With the latest entry at block 15 and the breakpoint on block 35, it examines blocks 35 through 16 and comes up empty. Marking block 15 as well starts another search window at that block, and the entry is found. Use this extra breakpoint when a turn can land 20 or more blocks past the last write.

Breakpoints carry no charge of their own. Billing depends on cache writes, cache reads and uncached input tokens. If the request also uses automatic caching (a top-level `cache_control` field), that takes one of the 4 slots.